**Our data model is one Claude Platform user profile per seat. A design agency with a dozen seats wants to pay for its own usage. Do I run the approval a dozen times?**

Run it once. Linked billing (beta) connects a customer's Claude organization to one of your user profiles so that the organization can pay for Claude API requests, and only one profile can link each organization. The twelve seat profiles can't all be linked to the agency. Anthropic recommends creating one more profile that stands for the agency's organization and linking that one. Afterward, send the agency's profile ID on requests that the agency pays for. The seat profiles remain usable on requests that you pay for yourself.